**Getting permission to run the Managed Agents server yourself**

A team that wants to host its own Claude Managed Agents server takes one of two paths, depending on whether access was already granted. Members of a Claude Console organization that has it only need to sign in to the Console and switch over to that organization. Where no such organization exists for you, contact your Anthropic account team, which is the place to request access to self-hosted Claude Managed Agents.